**I submitted a bunch of prompts to Claude as a batch from my Python script. I expected the answers to show up in what `create` returned, but I only got an ID and a status. Where are the actual responses?**

They come from a separate call. The Message Batches API processes requests asynchronously, and in the Anthropic Python SDK you get the per-request output by looping over `client.beta.messages.batches.results(batch_id)`. The Claude Cookbook's October 8, 2024 batch example first checks that the batch has finished, meaning its `processing_status` equals `"ended"`, and only then starts that loop:

```python
batch = client.beta.messages.batches.retrieve(batch_id)
if batch.processing_status == "ended":
    for result in client.beta.messages.batches.results(batch_id):
        print(f"Result for {result.custom_id}: {result.result.type}")
```

Here `client` is an `anthropic.Anthropic()` instance and `batch_id` is the `id` that `create` gave you.